**Q: No workload identity on my box. What does deploying a Claude Platform MCP tunnel by hand involve?**

Skip programmatic access (the Workload Identity Federation path) and use the manual flow, starting from a tunnel created in the Claude Console. Three tasks that the setup component would otherwise automate become yours:

1. Get the tunnel token from the Console.
2. Generate a certificate authority (CA) and a server certificate.
3. Register the CA in the Console.

For tooling, the Docker Compose deployment needs Docker and Docker Compose on the host in either flow. The manual one adds `openssl`, version 1.1.1 or later, so check your installed version before starting. MCP tunnels on Claude Platform are in research preview and require requested access.